The guest policy `restrict` is what a Slack Connect channel, one shared with another organization, stores after one particular kind of Claude Tag setup. Normally, adding Claude to a channel in Slack doesn't set the channel up if Claude is off there. A Slack Connect channel can be set up anyway when Claude can't confirm that a full member of your organization added it. This can happen while Claude Tag read-only mode is on. The Claude Tag API, which lists the channel afterward, is in beta for Claude Enterprise organizations only.